When a single entry in a Claude API request stands for a group of tools, which object should carry the prompt caching breakpoint? The answer is the entry as a whole. For the computer use and browser use toolsets, a marker there takes effect after the toolset's definition. For an MCP toolset, whose internal ordering you can't set, the API moves the breakpoint to the last expanded tool. In all three cases you add `cache_control: {"type": "ephemeral"}` to the toolset entry, such as the `mcp_toolset` entry, instead of to a member.